**When does a break rate deserve belief?**

A report that few conversations lose their reasoning is believable only if the Claude API is known to notice a break when one exists. Preserved thinking, the check that invalidates `thinking` blocks after an edit to earlier history, might simply not be running for the requests measured. The remedy is to damage a single conversation intentionally and watch the API report it. The Python script `drop_block_probe.py` does this when given `--self-test`.